**Three ways to get a website: the comparison in Anthropic's Rocket case study**

Rocket is a platform that generates websites from a single natural language prompt using Claude models. Anthropic's case study of the company sets it against two alternatives, a traditional agency and other AI tools. All figures below are the case study's own.

| Route | What the case study reports |
|---|---|
| Traditional agency | A comparable project might cost around $20,000 and take a month to deliver |
| Other AI tools | Some users had spent 10 or more hours iterating to reach a passable result |
| Rocket | About $200 and roughly 15 minutes for the comparable project |

Against the agency, the difference is stated in price and delivery time. Against other AI tools, it is stated in effort: the users who had iterated for 10 or more hours elsewhere found they could reach that result with one prompt on Rocket.

The case study illustrates what a prompt yields at two levels of complexity. At the simple end, one sentence asking for an indie electronic artist's landing page produces a full site that includes animations, embedded audio tracks and a look matched to the genre, with very few follow-up prompts required. More complex requests produce multi-page sites with booking flows, forms and navigation. For these, Rocket infers context from the prompt and uses it to decide on fonts, color schemes and layout.

On adoption, the case study says that more than a million users had built on the platform.